Residents message a city's service bot with complaints like "it's pitch dark on my corner", while the matching function is called `report_streetlight_fault`. The developer wants functions matched by meaning and has a semantic index ready.

The Claude API's tool search tool has two built-in variants, regex and BM25. For a method they don't provide, such as embedding-based retrieval or semantic search, the application defines its own search tool and runs the lookup client-side. When `claude-opus-5-5` calls that tool, the application replies with a standard `tool_result` containing `tool_reference` blocks, each naming a tool it found:

```json
{
  "type": "tool_result",
  "tool_use_id": "toolu_your_tool_id",
  "content": [
    { "type": "tool_reference", "tool_name": "report_streetlight_fault" }
  ]
}
```

The API expands each reference into the full definition, as it does for built-in search. `report_streetlight_fault` must be defined in the top-level `tools` parameter, normally with `defer_loading: true` so it stays out of context until found.